**Telling a finished Claude Code session from a paused one**

When Claude finishes a response, the session may be truly done, or it may only be paused until background work wakes it again. A handler for Claude Code's `Stop` event can make that distinction by looking at what is still running and what is scheduled. Empty lists mean there is nothing of either kind. The lists appear in the input provided the task registry is reachable, under the names `background_tasks` and `session_crons`:

```json
{
  "hook_event_name": "Stop",
  "background_tasks": [],
  "session_crons": []
}
```